**My stream accumulator started crashing after I enabled thinking token estimates. What changed?**

*Python, hand-rolled. It fails with a missing key when it appends thinking text, but only on some responses.*

Check whether those responses contain a `redacted_thinking` block, which the Claude API can return when part of the reasoning is redacted for safety. That block arrives whole in `content_block_start`, with encrypted data and no text field. With the `thinking-token-count-2026-05-13` beta header, `thinking_delta` events carrying `estimated_tokens` can follow inside it, leaving your code nowhere to append text. Look at the block type first:

```python
def apply_thinking_delta(block, delta):
    if block["type"] == "thinking":
        block["thinking"] += delta["thinking"]
    return delta.get("estimated_tokens") or 0
```

Count the estimate, leave the redacted block unchanged, and send it back like any thinking block.